**Q: How do I pull the settings that are actually enforced for one of our organizations through the Compliance API?**

Send a GET request to `/v1/compliance/organizations/{organization_id}/settings`, where `organization_id` is the organization's UUID:

```bash
curl https://api.anthropic.com/v1/compliance/organizations/$ORGANIZATION_ID/settings \
    -H 'anthropic-version: 2026-10-21' \
    -H "Authorization: Bearer $ANTHROPIC_COMPLIANCE_API_KEY"
```

This endpoint, called Get effective organization settings, returns the state in force after all policies are applied. That state can differ from what the admin console shows as configured, and it does not reflect limits that come from a member's role.

The organization has to belong to the organization hierarchy of the API key you use. An unknown organization returns 404, and so does an organization outside that hierarchy, so a 404 can mean either a wrong UUID or a key from a different hierarchy.